# Support thread: "The SDK accepted it, so why did the API refuse it?"

**Question.** We wrote our own drivers, the code that operates the browser and the desktop, for the beta browser and computer toolsets in Anthropic's Python SDK. The SDK raises nothing, yet the Claude API rejects some requests. It happens with screenshots from a large display, and separately when our browser has several tabs open. We also can't get two browser calls to overlap. Are we missing settings?

**Answer.** All three observations match known limitations, and they apply to the TypeScript SDK too.

*Large screenshots.* The SDK never resizes the images a computer toolset produces. If a `screenshot` or `zoom` image is over the model's limits, the API rejects it. Bring the image within those limits on your side, before it reaches the request.

*Tab problems.* The browser toolset's state report, which your Python class provides through `_browser_state` (the `browserState` option in TypeScript), has to follow the tab rules, and the API refuses a report that doesn't. The SDK won't catch a repeated tab ID, and it doesn't check the number of tabs. It also doesn't always check that one tab is active. Look at the reports your driver produces with several tabs open and check for:

1. Two tabs sharing an ID.
2. A tab count the API doesn't accept.
3. A report that doesn't have one tab active.

*Overlapping calls.* There is no setting to find here. A toolset runs its calls one at a time, whether it is the browser or the computer toolset, and you can't switch that behavior off. Plan the agent's timing around sequential calls on each toolset.